An integration at a wine-subscription company fetches the organization's security review results from Claude's Compliance API, and today it gets a 404. The developer who owns it remembers that his own permission to view the review page in claude.ai was removed last week, and he asks to have it restored.

Restoring it would not help. When the Compliance API answers a call, it does not check any member's access to the Security posture page, so his role on that page plays no part.

What he should check is whether the page is switched off. While the Security posture page is turned off, the Compliance API's Security posture endpoint returns 404 for that organization, and it keeps doing so until the page is turned on. An **Owner**, a **Primary owner**, or a member whose custom role has **Owner access** can turn it on.